During a long quiet stretch, a stored stream position that never moved could drop out of the upstream system's retention window. The MCP Events extension (SEP-3415, created 2026-10-05, status Final) prevents this by handing the client fresh positions when no events occur: in webhook `events/subscribe` refresh responses, in push heartbeats, and in poll responses whose `events` list is empty. The client saves each one as it would a position from a delivered event. The webhook value matches the watermark in delivery payloads and never runs ahead of unacknowledged events. In each case the field is `cursor`.